The Shortcut plugin for Claude operates through the user's own Shortcut account and the permissions attached to it. Its Claude marketplace listing states the consequence directly: Claude "sees and changes only what you can." Anything in Shortcut that the user cannot view or modify is therefore out of Claude's reach as well.